**Mixed content blocks in a Programmatic Tool Calling response**

Programmatic Tool Calling (PTC), which lets Claude call tools from code in the code execution environment, can put several block types into one Claude API response. In the Claude Cookbook example of November 24, 2025, a single `claude-sonnet-4-6` response had 6 blocks. It opened with a Code Execution Result from the previous script, continued with a Text block, then a Server Tool Use block holding new code, and then Tool Use blocks for the `get_custom_budget` calls made by that code. The stop reason was `tool_use`.